**Prompting the Daloopa integration for company fundamentals**

Daloopa is an integrated data source in Claude for SEC filings and fundamentals, and it may require a separate subscription or API key. With the integration enabled, a retrieval prompt can name the provider, the metrics and the time period:

"Using Daloopa, retrieve Microsoft's revenue, operating margins, and free cash flow for the last 12 quarters. Also pull segment revenue breakdowns for the same period."

These core metrics support an assessment of operational performance and cash generation, while the segment data reveals which business units drive growth and profitability.